**Claude for Government Desktop compared by role**

Anthropic's July 7, 2026 description of Claude for Government Desktop addresses three groups in a public sector organization, and each group gets something different.

| Role | What Anthropic says the role gets |
|---|---|
| Working team | The team can use Claude Code and Claude Cowork, both in public beta. |
| Administrators | They get default settings, spending controls and usage tracking. |
| Security team | It gets tamper-evident audit logs and ATO documentation. |

For the working team, the emphasis falls on tasks. Anthropic says that such a team can "modernize the software behind a public service or work directly with files on the desktop."

Administrators deal with configuration, money and measurement. Setting defaults is one of their capabilities. Spending can be both allocated and controlled across departments, while usage can be tracked for each user and for each model. An administrator who wants to divide spending between two departments uses the spending controls, and one who wants to see how much a particular person or model is used turns to usage tracking.

Security teams receive records and documents. Their audit logs are tamper-evident, a term for logs designed to reveal whether they have been altered. They also get documentation intended to support the agency's ATO (authorization to operate) process.